**Tried `"eu"` in my head as a region value for a Managed Agents agent. What's really allowed, and what does a working Python example look like?**

Only `"us"` and `"global"` are accepted. The field is `inference_geo`, and in Claude Managed Agents (beta) it sits in the agent's `model` object alongside `id`. This Python SDK call pins an agent to US inference and prints the pin from the response:

```python
agent = client.beta.agents.create(
    name="Geo-pinned assistant",
    model={
        "id": "claude-opus-5-6",
        "inference_geo": "us",
    },
    system="You are a helpful assistant.",
)

print(f"Inference geo: {agent.model.inference_geo}")
```

The created agent carries the value at `agent.model.inference_geo`, which lets you confirm the pin took hold. Not every model supports the setting: putting `inference_geo` on a model that lacks support returns a 400 error, so confirm support before swapping in a different model ID.